**Can Claude reason first and then make a required tool call?**

*I want a guaranteed call to my lookup tool, but I'd like Claude to think about the arguments beforehand. Will `tool_choice` plus adaptive thinking do both?*

No. With adaptive thinking, when `tool_choice` forces a tool call, the response starts with the call itself and contains no thinking. Forcing the call means giving up the reasoning step in that response.

There is a second catch: some Claude models reject forced tool use, so check that the model you call accepts it.

In a tool loop, adaptive thinking starts over for each request. Claude can think before the first call, after any result, or not at all. Write your code so that it handles responses both with and without thinking blocks.